**`ANTHROPIC_WORKSPACE_ID` in Claude Code**

`ANTHROPIC_WORKSPACE_ID` was introduced as an environment variable in Claude Code 2.1.141 (May 13, 2026). It served workload identity federation, in which a token is minted under a federation rule. When that rule covered more than one workspace, the variable scoped the minted token to a specific one.